**We're switching a service from SigV4 signing to an API key for Claude Platform on AWS. Having a key means the IAM policy can stay as is, I hope?**

The policy needs one more action. A principal that authenticates to Claude Platform on AWS with an API key must also be allowed `aws-external-anthropic:CallWithBearerToken`. That action belongs to the authentication layer, has no API route of its own, and doesn't bind to a workspace ARN, so grant it on `"Resource": "*"`. The statement that holds `ListWorkspaces` is the place for it:

```json
{
  "Effect": "Allow",
  "Action": [
    "aws-external-anthropic:ListWorkspaces",
    "aws-external-anthropic:CallWithBearerToken",
    "sts:TagGetWebIdentityToken"
  ],
  "Resource": "*"
}
```

Keep your other statements, including the one granting `sts:GetWebIdentityToken`, because API key callers still need both STS actions.